Soft deletes of retained data in a customer-held Enterprise Frontier Safeguards (EFS) S3 bucket come from an IAM role that holds `s3:DeleteObject` yet never removes an object version. The same role can read and write in `slab/`, `media/` and `slab-manifest/`, both at the top level and under `safeguards-data/`. Beyond those folders it reads the bucket's inventory reports and its configuration, such as versioning, lifecycle and encryption settings. In Anthropic's CloudFormation template this is `anthropic-efs-${RoleDigest}-maintenance`, RoleDigest being the stack's 20-character parameter.